**Is the break reminder just Claude's way of telling me I've hit my plan's usage limit?**

It isn't. Break reminders and quiet hours are boundaries you choose for yourself, and they are separate from your Claude plan's usage limits. A break reminder appears because you have spent the amount of daily time with Claude that you selected in settings. A quiet hours reminder appears because you opened Claude during a window you set aside for something else. Neither is a hard lock, so you can continue past either reminder. Both are optional, in beta on Free, Pro, Max, and Ultra plans, and managed under Settings > Wellbeing (Settings > Time and focus in the older Settings layout).